MagicSchool, a K-12 AI platform that flags concerning student messages, leaves much of the follow-up to each district's own policies. Keanon O'Keefe of MagicSchool said one option is to pause the interactive student chat rooms, which prevents any student interaction after classes. For after-hours monitoring, he said, some schools and districts employ additional platforms or companies that offer human review of flagged messages.